A developer who wants an MCP (Model Context Protocol) server to show its own interface inside AI applications, and who does not want that work tied to Claude alone, can build on an open extension to the protocol. Any AI application supporting the extension can run the resulting app. The extension is called MCP Apps, and it is the foundation for the interactive connectors in Claude.